Renaming an API field may touch both the server code and the user interface, and the two can live in different GitHub repositories. One Claude Managed Agents session can have both mounted, at `/workspace/backend` and `/workspace/frontend`. The token is set per repository, even when the value is the same. In Go (beta API), each repository becomes an `OfGitHubRepository` element of a `[]anthropic.BetaSessionNewParamsResourceUnion` slice.

```go
resources := []anthropic.BetaSessionNewParamsResourceUnion{
    {OfGitHubRepository: &anthropic.BetaManagedAgentsGitHubRepositoryResourceParams{
        URL:                "https://github.com/org/backend",
        MountPath:          anthropic.String("/workspace/backend"),
        AuthorizationToken: "ghp_your_github_token",
    }},
    {OfGitHubRepository: &anthropic.BetaManagedAgentsGitHubRepositoryResourceParams{
        URL:                "https://github.com/org/frontend",
        MountPath:          anthropic.String("/workspace/frontend"),
        AuthorizationToken: "ghp_your_github_token",
    }},
}
```